**Q: We run Claude Enterprise and already have groups set up. Can I give a whole group a project instead of inviting people one by one?**

You can. Sharing a classic Claude project with a group requires an Enterprise plan and is currently in beta. One prerequisite: an admin must first turn on "Share resources with this group" in that group's visibility settings. After that:

1. Click "Share" to the right of the project name.
2. Type the group's name in the Add people or groups field.
3. Select the group from the results, where it shows a group icon and the label Group.
4. Choose "Can view" or "Can edit."
5. Click "Share."

If the group isn't offered, confirm with your admin that the setting is on.